**Briefing: how Benchling selected Claude in Amazon Bedrock**

*Company.* Anthropic's case study lists Benchling, a biotech R&D platform, as a small company located in North America. Its industry is given as life sciences, with the additional tag Beneficial Deployments. The product listed is the Claude Platform and the partner is AWS (Amazon Web Services).

*Method.* Benchling evaluated models on domain-specific benchmarks, meaning tests made from real scientific data and workflows.

*Result.* The case study reports that Claude 3.7 Sonnet consistently outperformed other models in three respects: accuracy, flexibility and comprehension of scientific content. Co-founder Ashu Singhal described the testing this way: "When we tested various models on complex scientific documents, Claude 3.7 Sonnet could understand and extract data from complicated file formats. It handled complex transformations that other models simply couldn't."

*Security.* The case study says security was equally important for Benchling's customers. Life science companies entrust Benchling with their most valuable intellectual property, namely molecules and their associated data. Because Benchling is built on AWS infrastructure, using Claude through Amazon Bedrock kept the AI inside the secure AWS environment. In Singhal's words, "The ability to use models that stay within the AWS cloud, that are secured the same way as the rest of our product, dramatically increases our customers' trust in adopting AI."

*Decision.* Benchling chose Claude in Amazon Bedrock on the strength of both the benchmark results and the security arrangement.